**Q: One of the Enterprise Frontier Safeguards features we depend on now reads `inactive` for a customer. Who should I take that to?**

First confirm whether someone on your platform removed the customer's eligibility mark, the flag that marks them as eligible for Enterprise Frontier Safeguards (EFS). If nobody did, take the `inactive` feature to your Anthropic account team.

A scheduled read of `programs.efs` on each customer's user profile (`Programs.Efs` in C# and Go) is the routine check where a platform tracks EFS status, so include the features you rely on in what that check looks at.

This advice is for customers on EFS. When a customer gets zero data retention (ZDR) instead of EFS, the rules for stopping ZDR take its place.